**Q: I'm pretty new to this. My project builds with Gradle and I want to try calling Claude from it. What line do I add to pull in the library?**

Add the Anthropic SDK for Java as a Gradle dependency with this line:

```kotlin
implementation("com.anthropic:anthropic-java:3.27.0")
```

The string has three parts separated by colons. `com.anthropic` is the group ID, `anthropic-java` is the artifact ID, and `3.27.0` is the version of the SDK used in this example. The library is published on Maven Central and gives Java applications access to the Claude API. Your project needs Java 8 or later to use it.